A drone survey company has two kinds of agent job. Roof inspection summaries all follow one standard checklist, which the code currently pastes into every request. Custom site reports get criteria written for that client alone.

Both fit outcomes in Claude Managed Agents (beta), where a `user.define_outcome` event carries a `rubric`: Markdown criteria that a separate grader scores. The field accepts two shapes. The `text` shape holds the Markdown inline and suits the one-off reports. The `file` shape points to a file uploaded once with `client.files.upload(...)`, so many sessions can reuse the same checklist.

```python
# custom site report
inline_rubric = {"type": "text", "content": RUBRIC_MD}

# roof summaries; rubric is the result of client.files.upload(...)
shared_rubric = {"type": "file", "file_id": rubric.id}
```

Either Python dictionary goes in as the event's `rubric` value, which is required.